**Choosing an address at which app frames load**

Mei tests everything over IPv6 out of habit, so she types `http://[::1]:6274` to reach the MCP Inspector web client. When she opens the Apps tab to preview her recipe-card tool, the sandboxed frame does not load.

The address in her browser bar is the cause. The Apps tab renders MCP Apps, which are tools that carry UI, inside a sandbox gated by a `frame-ancestors` Content Security Policy (CSP). A bracketed IPv6 literal such as `[::1]` is not a valid CSP host-source.

The Inspector should be browsed at one of these instead:

- `localhost`
- `127.0.0.1`
- a hostname
- a LAN IPv4 address

A bare `http://[::1]:...` address is the form to avoid. Mei switches to `127.0.0.1` on the same port and opens the Apps tab again.